**Where do `command` and `restart` come from if nobody declared them?**

An application receiving shell requests from the Claude API sees input fields called `command` and `restart`, even though its request never described them:

```python
tools=[{"type": "bash_20250124", "name": "bash"}]
```

Those fields are defined by a schema that is part of Claude's model. Developers cannot alter it, and they do not send an `input_schema` to describe it. A tool of this kind is called schema-less, and the bash tool, shown above as declared in the Anthropic Python SDK, is one.